**What does the Deepline plugin for Claude actually do? I saw the name and have no idea what category it's in.**

Deepline is a plugin listed in the Claude marketplace, and it is aimed at sales and go-to-market (GTM) work. Its listing describes it as a way to find prospects, enrich work contacts and automate GTM workflows. It also tracks account signals, meaning events at companies you care about, such as hiring, funding and company news. A team building a prospect list or watching target accounts for funding announcements is the kind of user the description points to.